**Troubleshooting: a test server rejects update calls from the Anthropic Go SDK**

**Symptom.** You wrote a stub HTTP server to test an admin tool that uses the Anthropic Go SDK (anthropic-sdk-go). Reads from the beta services under `client.Beta.Organization` succeed, but updates never match a route.

**Cause.** The stub registers PUT or PATCH handlers for updates. In the beta organization services for Claude Code RBAC (role-based access control) group managed settings and for ClaudeTag Slack channels, Slack workspaces and bundles, `Update` and `Set` send POST.

**Fix.** Register GET and POST on the same resource path, and return data that fits the expected type.

- `ClaudeCode.ManagedSettings.RBACGroups.Set(ctx, rbacGroupID, params)` posts `anthropic.BetaOrganizationClaudeCodeManagedSettingRBACGroupSetParams` to /v1/organizations/claude_code/managed_settings/rbac_groups/{rbac_group_id}. It sets one group's managed settings and returns `*anthropic.BetaClaudeCodeRBACGroupManagedSettings`.
- `ClaudeCode.ManagedSettings.RBACGroupDefault` uses /v1/organizations/claude_code/managed_settings/rbac_group_default, which has no ID segment. Its only methods are `Get` (GET, `anthropic.BetaOrganizationClaudeCodeManagedSettingRBACGroupDefaultGetParams`) and `Update` (POST, `anthropic.BetaOrganizationClaudeCodeManagedSettingRBACGroupDefaultUpdateParams`). Each returns `*anthropic.BetaClaudeCodeRBACGroupDefaultManagedSettings`.
- `ClaudeTag.SlackChannels.Get` (GET, `anthropic.BetaOrganizationClaudeTagSlackChannelGetParams`) and `Update` (POST, `anthropic.BetaOrganizationClaudeTagSlackChannelUpdateParams`) share /v1/organizations/claude_tag/slack_channels/{id}. The result in both cases is `*anthropic.BetaClaudeTagSlackChannel`.
- `ClaudeTag.Bundles.Get` (GET, `anthropic.BetaOrganizationClaudeTagBundleGetParams`) and `Update` (POST, `anthropic.BetaOrganizationClaudeTagBundleUpdateParams`) share /v1/organizations/claude_tag/bundles/{bundle_id} and return `*anthropic.BetaClaudeTagBundle`.

**Related pitfall.** The `List` methods of these services return `pagination.PageCursor` results, so Go test code must expect that cursor-paginated type from a list call rather than a plain slice.